**Q: Which model IDs work with Claude Managed Agents?**

The Claude Managed Agents beta supports twenty models. Grouped by family, the IDs are:

- **Fable:** `claude-fable-5-2`, `claude-fable-5-1`, `claude-fable-5`
- **Mythos:** `claude-mythos-5-2`, `claude-mythos-5-1`, `claude-mythos-5`, `claude-mythos-preview`
- **Opus:** `claude-opus-5-6`, `claude-opus-5-5`, `claude-opus-5`, `claude-opus-4-8`, `claude-opus-4-7`, `claude-opus-4-6`, `claude-opus-4-5-20251101`
- **Sonnet:** `claude-sonnet-5-6`, `claude-sonnet-5-5`, `claude-sonnet-5`, `claude-sonnet-4-6`
- **Haiku:** `claude-haiku-5-5`, `claude-haiku-4-5-20251001`

Two IDs carry a date suffix, `claude-opus-4-5-20251101` and `claude-haiku-4-5-20251001`, while the rest don't. The model is part of the agent's definition. In the Python SDK you pass it as `model` to `client.beta.agents.create`, for example `model="claude-opus-5-6"`.